# Claude Code by platform: what changed from October 30 to November 18, 2025

Several Claude Code changes in this period applied to a single operating system, build, provider or editor. This reference groups them by environment.

## Microsoft Foundry
Support arrived in version 2.0.45 (November 18, 2025), the release that also added the `PermissionRequest` hook for approving or denying tool permission requests automatically through custom logic.

## Vertex
Version 2.0.31 (October 31, 2025) added Web Search support, limited to supported models.

## Windows, native installation
The shortcut for switching modes became shift+tab in version 2.0.31. Before that release it was alt+m.

## macOS
When API key errors occurred while the keychain was locked, version 2.0.30 (October 30, 2025) started showing a hint to run `security unlock-keychain`.

## Native build
SSE MCP servers, which are Model Context Protocol servers using the SSE transport, were enabled on the native build in version 2.0.30.

## VS Code extension
Version 2.0.35 (November 6, 2025) made the extension respect `chat.fontSize` and `chat.fontFamily` across its entire UI. Font changes took effect at once, with no reload required.

## A change not tied to a platform
Version 2.0.30 dropped support for custom ripgrep configuration. The removal fixed an issue in which Search came back with no results and config discovery failed.

To see which of these an installation includes, compare the output of `claude --version` with the version numbers above.